# Worked example: one Claude Code mod pane on four screens

A Claude Code mod, a plugin that draws in the interface, opens a log pane from a command the user runs:

```javascript
await $.ui.open({ id: 'build-log', title: 'Build log', closeOnEscape: true, rows: 10, columns: 60 })
```

Only `id` is required. `title` becomes the tab label when several panes are open, and `closeOnEscape` lets Esc close the pane. The call leaves out the remaining optional fields: `focus`, which requests keyboard focus, `holdToasts` and `placement`.

**A 200-column fullscreen terminal, never resized.** The pane sits beside the transcript. The cap is 45% of the terminal's width, or 90 columns here, so the request for 60 is within the limit.

**The same terminal after the user resized a pane to 75 columns in an earlier session.** The pane opens at 75, not 60. A width the user set beside the transcript replaces `columns`, whether it was set in this session or a previous one. The 45% limit covers the user's width too.

**A narrower terminal.** The pane is a framed region above the prompt, so `rows: 10` is the request that matters. Without `rows`, the default is a third of the space.

**The VS Code extension.** Neither `rows` nor `columns` counts, because the extension sizes the pane itself. In a chat panel 900 pixels wide, which is past the 800-pixel threshold, the pane docks beside the conversation. The mod's `ui.render` hook then reads `'dock'` from `e.props.placement` and `true` from `e.viewport.isFullscreen`. In a 600-pixel panel, the pane draws above the prompt box with `placement` set to `'inline'` and scrolls after 12 rows.